When one instance of an app runs in the Zoom main client and another runs in a meeting, the Zoom Apps SDK (`@zoom/appssdk`) can link them with `connect()`. For posting a message, an object such as `{ type: 'update', data: {...} }` is first turned into a string with `JSON.stringify` and then supplied as the `payload` option of `postMessage`. This pair of methods makes up the SDK's Communication APIs.

```javascript
await zoomSdk.postMessage({ payload: JSON.stringify({ type: 'update', data: {...} }) });
```